**Checking the protocol revision before adding subscriptions**

Mei maintains a Model Context Protocol (MCP) server built on an older protocol revision. Her users want their agents to be told when something happens upstream, and she wonders whether she can add that without upgrading.

The feature is the MCP Events extension from SEP-3415 (created 2026-10-05), identified as `io.modelcontextprotocol/events`. It is defined for protocol revision `2026-07-28` and later, because it relies on per-request client capabilities, `server/discover` and `subscriptions/listen`. Earlier revisions have none of these, so Mei has to move to `2026-07-28` or later first.

Her server then advertises the identifier in the capabilities that `server/discover` returns. An empty settings object declares event support with no list-change notifications:

```jsonc
{
  "result": {
    // Other response fields...
    "capabilities": {
      "extensions": {
        "io.modelcontextprotocol/events": {},
      },
    },
  },
}
```